**My self-hosted Agent Proxy runs on AWS, so I assumed I could federate into Google Cloud with an AWS credential source. Is that supported?**

It isn't. For Workload Identity Federation, Claude Code's self-hosted Agent Proxy refuses AWS sources, along with executable and certificate sources. The federation token has to come from a file or from a URL on a loopback or link-local IP address.

The credential file that `GOOGLE_APPLICATION_CREDENTIALS` points to can be one of three kinds:

- a service account key
- Workload Identity Federation, under the token rule above
- service account impersonation, where the source is a service account key or federation

Whichever you pick, send a test request, since a bad file doesn't stop the proxy from starting.